Cleaning up after a Zoom video session ends is treated as mandatory in the Zoom plugin's `ui-toolkit/web` skill: its must-remember rules list calling `destroy()` on cleanup as an "always" and skipping `onSessionClosed` cleanup as a "never". The pattern shown registers a callback for the close event that tears down the Zoom Video SDK UI Toolkit instance, imported as `uitoolkit`:

```javascript
uitoolkit.onSessionClosed(() => uitoolkit.destroy());
```

With this listener in place, `destroy()` runs when the session closes.